**I ported our Python script to TypeScript and kept `client.beta.deployment_runs`. Why is that wrong?**

The resource name differs by language. For Claude Managed Agents deployment runs (the record of each trigger attempt, in beta under `managed-agents-2026-04-01`), Python uses `client.beta.deployment_runs` and TypeScript uses `client.beta.deploymentRuns`. The `list` parameters keep their spelling in both: `deployment_id`, plus the optional `has_error` filter that returns failures only.

```python
for run in client.beta.deployment_runs.list(deployment_id=deployment.id, has_error=True):
    print(run.created_at, run.error.type, run.error.message)
```

```typescript
for await (const run of client.beta.deploymentRuns.list({
  deployment_id: deployment.id,
  has_error: true,
})) {
  console.log(run.created_at, run.error?.type, run.error?.message);
}
```

Omit `has_error` to list all of the deployment's runs.